Tomás runs the sign-in server at a publishing house. His colleague, an organization Owner, is filling in a Claude Tag form so Claude can call the company's APIs, and asks whether one box really needs a value.

The box is **Issuer URL**, part of an authorization server connection on the **Federated agent access** page. In such a connection, Claude presents a short-lived identity token to an OAuth 2.0 server the organization runs and gets an access token back. The field is optional. Left empty, the token endpoint itself serves as the audience. Filled in, it has to be an HTTPS URL on the same host as the token endpoint; anything else is refused. So Tomás either supplies the issuer identifier his server uses on that host or tells his colleague to leave the box blank.